# Review of a draft runbook: Claude's Slack connector

An IT lead at a company on an Enterprise plan submitted this draft for setting up the Slack connector, which lets Claude in claude.ai search Slack on Team and Enterprise plans.

> 1. Any employee installs the Claude app in Slack.
> 2. For a new workspace, repeat the installation.
> 3. An Owner enables the connector, and setup is finished.
> 4. Ask Claude about Slack.

**Line 1: wrong role, missing steps.** A Slack admin adds the app. The admin opens the Claude app's listing in the Slack App Marketplace, selects **Add to Slack**, then reviews and approves the app for the organization. The runbook should also record the deployment choice, which is either org-wide or specific workspaces.

**Line 2: use the path for later additions.** From the Slack management workspace, go to **Integrations > Installed apps > Add to more workspaces** and turn on every workspace that should have the Claude app.

**Line 3: only half of the process.** The Owner's step is correct and happens once, at **Organization settings > Connectors** in claude.ai (claude.ai/admin-settings/connectors). A second stage follows, in which each member connects their own account. Add it as a separate line.

**Line 4: turn the connector on first.** In a claude.ai conversation, the member selects **+** at the lower left of the message box, chooses **Connectors**, and turns on **Slack**. A useful test is a question about something discussed in the workspace, such as asking Claude to find a particular thread and summarize it. Claude answers from the channels, direct messages, and files that it searches.